**Import history** in Claude Desktop (Claude for Government) shows the older of two imports in the lower position. That order matters if you ran both the Claude for Government Web import and a zip file import from another computer. Removing the older, lower import deletes any conversation that is in both imports. You can restore the conversation by running the other import again. When that other import is the web app import, your web app projects then appear twice.